A build engineer spends his mornings on upkeep of the pipeline that tests and ships code, and he would like an agent that checks its own repairs before handing them over. CircleCI built such an agent, called Chunk. According to Anthropic Deputy CISO Jason Clinton's July 21, 2026 article "How Anthropic secures its AI-native software development lifecycle," Chunk is an autonomous agent on Claude that resolves CI/CD (continuous integration and deployment) maintenance issues. It validates its own fixes before a human ever sees them.

Clinton reported that this approach doubled the rate at which agent tasks convert into completed pull requests. He cited CircleCI alongside Intercom as an organization that reached a conclusion similar to Anthropic's on automating review at the test stage.